Priya, a junior in-house counsel on an acquisition, opens an email from Acme with a signed consent form attached. She wants the deal's running list of closing items to show that only a countersignature remains.

The closing-checklist skill in Anthropic's claude-for-legal corporate-legal plugin handles this through Mode 3, the status update. She types the command, then the item ID and the new status:

```
/corporate-legal:closing-checklist
CP-002: Acme responded, consent form attached, needs countersignature
```

The skill tells Claude to find the matching item, here `CP-002`, and change both its status and the last-updated date. The update does not have to come from a person. Mode 3 also accepts updates from the dataroom-watcher agent, which checks the checklist daily. When a status update is provided, the skill runs Mode 3; without one, it runs Mode 4, the report of what is blocking close.